A market researcher can no longer send messages in Claude, yet her teammates are still working and her admin says the team's shared money is only half spent. Both wonder whether something is broken.

Her organization is on a Claude Enterprise plan and uses a pooled group budget (beta), one shared monthly amount for the whole group. With a pooled budget, every request counts against two things at once: the user's own monthly spend limit and the group's pooled budget. A user stops when their own limit runs out, or when every pooled budget they can use is used up.

The pool still has money here, so the researcher has reached her own limit. She can click "Request more" in the message box. The admin finds the request under Review requests and can raise the member monthly limit through "Edit limits" in Organization settings > Usage.